# Two Default Interview Processes Compared

The job-post-builder skill in Anthropic's Small Business plugin treats the interview process as a critical part of its role intake, because the interview guide is organized by stage and every stage receives its own question set. Claude is told to ask about the number of rounds, who conducts each one, what each assesses, and whether any stage has a take-home exercise or work sample. When the user does not know yet, the skill has Claude suggest a sensible default based on role level and company size, then confirm it before proceeding. Two defaults are spelled out.

| | Small business default | Larger company default |
|---|---|---|
| Applies to | A business under roughly 25 people | A mid-senior individual-contributor (IC) role at a larger company |
| Shape | Two owner-run stages plus a work sample | Five stages |
| Recruiter | None | Runs the phone screen |
| Skip-level interviewer | None | A skip-level or exec runs the last stage |

## Under roughly 25 people

The sequence is a 20-minute screening call, then a working interview, then a short final talk on terms and start date.

## Larger company, mid-senior IC

A recruiter's phone screen covers communication, baseline fit and logistics. The hiring manager then examines scope, ownership and role-specific depth. A team member conducts a peer interview on collaboration and working style. A senior IC leads a skills or case exercise that tests relevant technical or domain depth. The final or culture interview, held by a skip-level (a manager above the hiring manager) or an exec, concerns values and long-term trajectory.

The two defaults close differently: the small business ends on terms and start date, and the larger company ends on values and trajectory.